**Writing the first tickets for our Claude Opus 5.6 move. What belongs under "access and model ID" no matter which model a team runs today?**

Ticket one is confirming that your platform offers Claude Opus 5.6. Only after that do you change the model ID in your Messages API code to `claude-opus-5-6` and update any SDK, framework, or gateway that needs to recognize it.

Two platforms add a ticket. Teams on Amazon Bedrock check their endpoint and regional prefix, and teams on Microsoft Foundry create a deployment hosted on Anthropic. These steps are the same for every starting model, Opus or Sonnet. Keep more tickets open beyond these, since requests that work on your current model can return a 400 error on Claude Opus 5.6 if you change only the ID.